The `content` field of a `tool_result` block can carry an error message when a programmatically called tool fails. In programmatic tool calling on the Claude API, Claude's code in the code execution container (`code_execution_20260120` or later) is what invokes the tool, so that code is what gets the message:

```json
{
  "type": "tool_result",
  "tool_use_id": "toolu_abc123",
  "content": "Error: Query timeout - table lock exceeded 30 seconds"
}
```

Claude's code receives this error text and can handle it appropriately.